Users of Hamid's research-notes chatbot sometimes paste in a long article late in a session. His code appends the message first and looks at the total size afterward, by which time the request is already too large.

The Claude Cookbook recipe "Session memory compaction" reverses that order in the `chat()` method of its Python class `InstantCompactingChatSession` (Anthropic SDK, `claude-sonnet-4-6`). The limit check comes before the new message is added:

```python
if self.current_context_window_tokens + estimate_tokens(user_message) >= self.context_limit:
    self.compact()
self.messages.append({"role": "user", "content": user_message})
```

Here `estimate_tokens` supplies a token estimate for the incoming message, and `context_limit` (default 12000) is the point at which the conversation is compacted. By the time the condition is true, the session memory, a summary of the conversation, has already been built in the background, so `compact()` just swaps it in instantly.